**An 800-character explanation gets cut, and the block holds**

If an AI security server denies a prompt and explains itself in 800 characters, the text is truncated to the 500-character limit and the request is still rejected. The same explanation sent alongside `allow` would be ignored. On a file frame, where the server judges a file, it might never reach the end user. In Inference hooks, open only to Claude Enterprise organizations, this user-facing text is a string or null and travels in the verdict's `deny_reason` field.